**I'm new to this. I run a small agency on Upwork and was wondering whether Claude's Upwork plugin has any overview or money tools that fit me, or only ones for individuals?**

There is a dashboard tool for agencies. The Upwork plugin for Claude lists three dashboard tools, one per account type:

```
upwork__get_client_dashboard
upwork__get_freelancer_dashboard
upwork__get_agency_dashboard
```

For finances, the plugin lists two tools, `upwork__get_client_financials` and `upwork__get_freelancer_financials`. The financial tools are therefore named for clients and freelancers, while the dashboards are named for clients, freelancers and agencies. A separate tool, `upwork__get_agency`, also has agencies in its name.